Halfway through onboarding a hotel group, a developer at a guest-review reply service tries to connect storage that the hotel group owns. The call names the group's profile ID and fails with `grant_required`. A teammate suggests dropping the ID to see whether the call passes.

The developer should not do that. The service offers Enterprise Frontier Safeguards (EFS) to its customers on Claude Platform, and the failing step is the registration of a customer's bucket with that customer's user profile ID. `grant_required` is an error that this registration can return, and the response to it is to contact the company's Anthropic account team. Retrying the registration without the user profile ID must not be used to get past the error.